**Briefing: artifact changes announced when Claude Docs, Slides, and Design left beta**

Anthropic's changelog entry titled "Claude Docs, Slides, and Design are now out of beta" announced that the three products had finished their beta period and had reached every Claude plan, Free included. The same entry listed three changes to Claude artifacts that concern organizations and the admins who run them.

*Encryption keys.* Artifacts gained support for customer-managed encryption keys, meaning encryption keys that the customer manages. Anthropic introduced this support together with the release of Docs, Slides, and Design out of beta.

*Templates.* The set of artifact templates in use within an organization is an admin decision. An admin chooses which of the templates the organization uses.

*External sharing.* A Claude user can share an artifact with someone who is not part of the user's organization. This ability is conditional: it applies only if the organization's admin allows it. A member whose admin has not allowed it cannot share outside the organization.

Two of the three changes are described in terms of an admin's choice. Template selection is made by the admin directly, and external sharing is an action taken by users that depends on the admin's permission. The third change, customer-managed encryption keys, was announced as a capability that artifacts now support.